**Got a 400 with `credential_read_only` trying to delete a Claude Tag Bundle credential. What does that mean?**

The credential you targeted is read-only, which means it is changed in claude.ai. The Claude API's beta Delete Bundle Credential endpoint (`DELETE /v1/organizations/claude_tag/bundles/{bundle_id}/credentials/{credential_id}`) reports this case with HTTP status 400 and sets `error.details.error_code` in the response body to `credential_read_only`. The place to make changes to such a credential is claude.ai, not this API call. In code, match on that exact error code instead of on the status, since the endpoint also uses HTTP 400 for `bundle_attachment_not_supported` and `bundle_on_call`.